**`report_findings` as the channel for a verdict**

`report_findings` is the tool through which a verifier subagent is told to deliver its verdict in Anthropic's Python orchestration mode example for the Claude API. The verifier receives the original subtask plus its result, and its prompt asks for a summary of `refuted: <why>` or `confirmed: <why>` that cites the deciding file:line or command output. It is instructed to re-derive claims with bash, attempt refutation, and choose refuted when unsure. Bash here runs on the local machine with no sandbox.

```python
"Default to refuted if uncertain. Call report_findings with "
"summary 'refuted: <why>' or 'confirmed: <why>', citing the file:line or command "
"output that decided it.\n\n"
```